Teams that store their Claude Developer API keys in a secrets manager and handle rotation on their own may want a key with no end date. Whether they can have one depends on the organization. Under a maximum expiration policy, the Claude Console caps preset durations and custom dates at the maximum and withholds the open-ended choice. Without such a policy, the expiration option meant for these self-rotated keys is available at creation, and it is labeled **Never**.